Suppose you select two lines in a Python file in VS Code and ask Claude about them. Claude can see that selected text and knows which file is open without any extra step from you. Visibility of the open file and the current selection is the default behavior of the Claude Code extension for VS Code.